**Turned off local sessions and SSH through managed settings. What should the Desktop UI look like if it worked?**

Restart Claude Desktop on a computer that has the settings, then open the environment selector in the **Code** tab. Each key leaves a visible sign there. When `disableDesktopLocalSessions` is `true` (the key that turns off running Claude Code on the user's own computer, for Desktop v1.37937.0 or later), the computer you're testing on is either grayed out or missing from the list. When `sshHostAllowlist` is the empty array `[]`, which turns SSH sessions off, the selector lists no saved connections and the **Add SSH connection** option has disappeared.